**Q: All I want is my own layout and a toolbar around the Zoom video in a Windows app, and I'm short on time. I assume I don't have to handle raw frames for that?**

That's correct. The Zoom plugin's Meeting SDK (Windows) skill points this case to the SDK-Rendered approach, which uses `ICustomizedVideoContainer`. It recommends SDK-Rendered when you just need a meeting window with a custom layout, when you want your own toolbar or controls around the video, when development speed matters, and when you don't need to touch the video pixels.

The SDK decodes the video and renders it into your window using Direct3D, while you position each video element with `SetPos(RECT)`. One limit applies: this approach gives no access to raw video frames, so it can't apply custom filters or effects.